**Prefix check: two conditions, one 400 error**

Each request to Claude Fable 5.2 goes through a prefix check, which catches edits to earlier parts of a conversation. It fails when two things happen together: `system`, `tools` or earlier messages change mid-conversation, and thinking blocks are then sent back. The request receives a 400 error. Messages API code that builds the `messages` array itself is the code exposed to this failure. Where Claude Code, claude.ai, Claude Managed Agents or the Claude Agent SDK manages the conversation history, moving from Claude Fable 5.1 changes nothing in this respect.